How do you prove that a rule is being enforced when every legitimate request already satisfies it? A developer of a construction-scheduling tool faces this with her agents' sign-in path.

Keycloak accepts workload authorization grants from her self-hosted Claude Managed Agents deployment but doesn't check `typ`. In its place, a client profile with a `jwt-claim-enforcer` executor limits the claim `platform`, which only grants carry, to `managed_agents`.

The test asks for a claim that grants lack. Replace the executor's claim name with one such as `platform_test`, then have the test agent call a tool in a new session with a vault credential that has every scope. The session's deployment log must have an `answer` of `invalid_request`. Set the claim name back to `platform`, and the same call must work again. While the name is changed, any agent can be stopped.